**Any flag like "has comment" on attestation events?**

*I don't need the text. I just want to know which Security posture attestations were saved with a justification.*

There is no such flag. The Compliance API's Activity Feed records neither the comment saved with an attestation nor any mark that one exists.

Comment edits leave only an indirect trace. Changing a comment takes a new save, and the feed logs it like any other save with the same value: an `org_security_control_attestation_updated` activity with `action` `renewed`, where `status` equals `previous_status`. On or before October 23, 2026 (UTC), such a save could appear as `changed`. Nothing in the activity reveals that the comment was the reason for the save.